**Q: Years and line items for the initiating-coverage XLS model?**

A: The quality checklist of the initiating-coverage skill (equity-research plugin, anthropics/financial-services repository) asks for 3-5 years of historical data and 5 years of forward projections, running from FY+1 through FY+5. Revenue in the Excel model must be broken down three ways: by product, by geography and by channel. Each of the three financial statements has its own size range. The full P&L (profit and loss statement) needs 40-50 line items, the full cash flow statement needs 30-40 line items, and the full balance sheet needs 35-45 line items.